**Building one tool for both Console and Enterprise organizations**

A developer who supports both kinds of organization can share the code paths that list members and send invites, because Claude Console and Claude Enterprise reach the same `/v1/organizations/` endpoints for those tasks, each with its own type of key. Features built on groups or custom roles have to be limited to Claude Enterprise, the only organization type where those endpoints exist. All of it belongs to a single interface, the Admin API.